A side-by-side check places the old and new outputs of a Claude API application next to each other for a sample of real inputs, so the effect of a latency change on answers can be inspected. `/claude-api latency-optimize` uses it as a low-cost quality check in an unattended run that has a budget but no eval, and may suggest it to users who can't build an eval now. It is no substitute for one: every result is still labeled "quality not checked".